**Weak fits for programmatic tool calling (Claude API)**

Programmatic tool calling, where Claude's code invokes tools in a code execution container (`code_execution_20260120` or later), is a poor match for three situations. In strictly sequential workflows, each call depends on Claude reasoning over the previous result, so the script cannot skip the model round trip. With a small number of calls and small responses, container and script overhead can exceed the savings, especially on the first turn of a conversation. Tools that require immediate user feedback between calls are also a weak fit.